`type` and `max_list_cost.currency` are the two fixed fields of a Claude Managed Agents session budget, the optional hard spend cap set at session creation. `type` is always `"limit"`. The currency field takes an uppercase ISO-4217 code, and `USD` is the only one supported. A $5 budget, with its amount in cents, looks like this:

```json
{"type": "limit", "max_list_cost": {"amount": "500", "currency": "USD"}}
```